**Claude Code won't start in VS Code. What does the error banner give me?**

*I remember that banner as a dead end that told me nothing about fixing the problem. Still true?*

The banner was improved in Claude Code 2.1.336, released December 3, 2026. The VS Code extension shows this error banner when a start fails, and the release changed it in three ways.

First, Try again began appearing after more failures than before. Second, when the cause is a missing program or wrapper, the error names the fix. Third, the keyboard returns to the message box.

On 2.1.336 or later, read the banner text before anything else, because a missing program or wrapper comes with its remedy stated, and then use Try again if it's offered.